**Q: What makes some Claude Tag domain entries come back with `read_only: true` while others in the same Bundle are editable?**

An entry becomes read-only when it carries a setting that the Claude Tag API has no way to set. The API is in beta for Claude Enterprise organizations only. Settings of this kind include:

- **A condition:** an extra test on the request in Common Expression Language (CEL), visible in `match.condition`.
- **A priority of its own:** this moves the entry's place in the order of precedence, the sequence in which matching entries are checked. The API doesn't show the priority.
- **An approval requirement.**

These three are examples, so other settings could have the same effect. You can still read such an entry, but updating or deleting it returns `400` with `domain_read_only`.